A market research firm runs one agent that reads a dozen competitor websites in turn before writing a briefing. The job is slow, and by the eighth site the agent's context is packed with raw page text.

A multiagent session in Claude Managed Agents (beta, header `managed-agents-2026-04-01`) fits this job. One agent, the coordinator, delegates pieces to subagents. Each subagent works in its own thread with a fresh context window, the threads run in parallel, and only the reports return, so the coordinator's context stays small.

Three kinds of work are good fits: parallel research across sources, reading large amounts of material without filling the coordinator's context, and specialists with narrow prompts and tool sets in place of one agent carrying every tool. The firm enables delegation through the top-level `multiagent` field, type `multiagent_20261001`, on the coordinator's `agents.create()` call.